**Choosing the recipient session yourself**

When you already know which Claude Code session should receive a message, Claude does not have to list your sessions to find it. Point at the session in your prompt, as in "Let @api-worker know the schema migration finished". You produce that reference by typing `@`, entering the start of the name and selecting the session from the typeahead, much as you would for a subagent. This is an `@` session mention for cross-session messaging, available in Claude Code v2.1.232 or later (on native Windows, messaging begins at v2.1.234).